**Claude sent my protein as .cif. I need PDB. Quickest way?**

Convert it from the protein viewer in Claude Science. Open the `.cif` file that Claude sent in your chat, select **Download**, then select **PDB**.

Two conditions apply. The conversion works for structures of up to 35,000 atoms. It also requires adding Claude Science on a paid plan: the Free plan lets you view a protein's `.cif` or `.pdb` file in 3D on a computer, but not convert it. On Team and Enterprise plans, **Artifacts** needs to be on as well. For a new structure, you can name the format in your request, as in "Get the structure of human hemoglobin as a PDB file."